**The `BetaTunnel` object returned by Archive Tunnel**

`BetaTunnel` is the object that represents an MCP tunnel, and the Claude API's Archive Tunnel endpoint returns it. An example 200 response holds `id`, the timestamps `archived_at` and `created_at`, `display_name`, `domain`, and `type` set to `"tunnel"`:

```json
{
  "id": "id",
  "archived_at": "2019-12-27T18:11:19.117Z",
  "created_at": "2019-12-27T18:11:19.117Z",
  "display_name": "display_name",
  "domain": "domain",
  "type": "tunnel"
}
```

The endpoint is part of the Tunnels API, a research preview that requires the `anthropic-beta: mcp-tunnels-2026-06-22` header and may change without a deprecation period.